Five kinds of learning material accompany Claude Platform, the home of the Claude API. Key terms and concepts are in the Glossary. In-depth production guidance for common use cases comes from the use case guides. For code samples that can be replicated, a developer turns to the Claude Cookbook, and for step-by-step lessons, to Courses. Anyone after a deployable application built with the API goes to Quickstarts. Together they form the list headed "Learning resources".